**Q: The Claude Code installer finishes in my GitLab job on Google's `google-cloud-cli:slim` image, but the shell can't find `claude`. What did I miss?**

Most likely the PATH export. The installer places `claude` in `~/.local/bin`, which isn't on PATH in that image. The example GitLab CI/CD job (beta) for Claude Code on Google Cloud's Agent Platform starts like this:

```yaml
image: gcr.io/google.com/cloudsdktool/google-cloud-cli:slim
before_script:
  - apt-get update && apt-get install -y git && apt-get clean
  - curl -fsSL https://claude.ai/install.sh | bash
  - export PATH="$HOME/.local/bin:$PATH"
```

It installs git with apt-get, installs Claude Code with the install script, and then adds `~/.local/bin` to PATH so that the later `claude` command can be found.